**A coworker told me the version header is mandatory when listing workspaces. Which headers does that endpoint actually take?**

The Claude API reference marks that header as optional for this call. List Workspaces (`GET /v1/organizations/workspaces`, beta organization API) accepts two headers, both optional: `anthropic-version`, which is a string, and `anthropic-beta`, which is an array of AnthropicBeta values.

The documented example does send a version, along with a bearer token for authentication, and it sends no `anthropic-beta` header:

```bash
curl https://api.anthropic.com/v1/organizations/workspaces \
    -H 'anthropic-version: 2026-10-21' \
    -H "Authorization: Bearer $ANTHROPIC_API_KEY"
```